**Q: Is bumping Claude's code execution tool from `code_execution_20260120` to `code_execution_20260521` worth a ticket? What do I actually gain?**

You gain one thing: a better-informed model. With `code_execution_20260521`, the tool description tells Claude that every Python cell in programmatic tool calling (sandbox code calling your request's other tools) has a 90-second wall-clock limit. Knowing that, Claude can budget cells that would run long.

The runtime underneath is the same for both versions, and the change in a Python SDK request is the type string:

```python
tools=[{"type": "code_execution_20260521", "name": "code_execution"}]
```

On Claude Haiku 4.5 there is no benefit, since programmatic tool calling isn't available on that model and both versions behave like `code_execution_20250825`.